`read:claude_tag` and `write:claude_tag` are the scopes an Enterprise Admin API key needs for the Claude Tag API (beta, Claude Enterprise only). The read scope is the baseline, and the write scope is added to make changes. The organization's primary owner creates the key. A key alone isn't sufficient: Claude Tag, which is Claude as a teammate in Slack, must already be set up with at least one Slack workspace or Enterprise Grid.